`/legal-clinic:ramp`, also written `/ramp`, is the command that the incoming student cohort runs at the start of the next semester in the legal-clinic plugin from Anthropic's claude-for-legal GitHub repository. It surfaces the end-of-semester handoff memos for the cases each new student is assigned. Students therefore read the memos for the cases they inherit during `/ramp`.

```
/legal-clinic:ramp
```